MakeBox for Pinterest, a Claude marketplace plugin for creating, publishing and scheduling Pinterest Pins, includes six components that each handle one area of work: `connect-pinterest`, `create-pin`, `manage-boards`, `pinterest-insights`, `pinterest-workspace` and `plan-pin-schedule`. Along with these six, it includes `makebox-pinterest-manager`, which the listing presents separately and describes as a Pinterest content manager for the user's own accounts.